Finding WCAG 2.1 AA compliance issues in a page design is the job of an accessibility audit. The Claude Marketplace plugin that lists this as one of its uses is Design, and under the heading Accessibility Audit its page offers the sample prompt "Audit this page design for WCAG 2.1 AA compliance issues".